**Q: When the Claude for Manufacturing plugin drafts a supplier quote request, where does it get the vendors to ask?**

The `supplier-quote-request` skill reads its candidate list from the `### Approved suppliers` table in the plant's config profile, the setup file that the plugin's skills read at run time. Onboarding fills that table at Step 8, and its columns are Commodity, Approved and Notes:

```markdown
### Approved suppliers

| Commodity | Approved | Notes |
|---|---|---|
| 4140 bar | VEND-3310, VEND-3402 | |
| Black oxide | VEND-5120 | single source |
```

A commodity with only one approved supplier, like black oxide here, is marked single source. The mark lets the supplier skills flag that situation rather than discover it.